An economist advising an industry group wants to read what competitors and advocates have submitted in response to a proposed rule, along with the agency's supporting analyses, and follow that one proceeding over time. The Regulatory Source Catalog for the reg-feed-watcher skill, in the regulatory-legal plugin of Anthropic's claude-for-legal repository, recommends the Regulations.gov API for docket-level tracking and for pulling comments. The endpoint is:

```
https://api.regulations.gov/v4/documents
```

It is a JSON API covering rulemaking dockets, public comments and supporting documents. Unlike the open Federal Register API, it requires a key. The key is free but must be registered, and the economist can obtain it at open.gsa.gov/api/regulationsgov/. The catalog's URLs were verified as of May 2026.